**Side by side: one approval policy in Python and TypeScript**

Both of Anthropic's SDKs with the beta computer toolset accept a `confirm` callable, which returns a boolean before a desktop call runs. A driver that implements `type`, `key`, or `hold_key` can't be constructed without it (a configuration error results) unless `configs` switches those tools off. Below, `MyDesktop` is your driver class, and the prompt and `shown` functions are your own.

| | Python | TypeScript |
| --- | --- | --- |
| Context type from | `anthropic.tools.computer` | `@anthropic-ai/sdk/helpers/beta/toolsets` |
| Tool name | `context.member` | `ctx.member` |
| Input to display | `context.input.to_dict()` | `ctx.input` |
| Result | `bool` | `Promise<boolean>` |

```python
from anthropic.tools.computer import BetaComputerConfirmContext

ASK_FIRST = {"type", "key", "hold_key"}

def confirm(context: BetaComputerConfirmContext) -> bool:
    if context.member not in ASK_FIRST:
        return True
    return ask_user(f"{context.member}: {shown(context.input.to_dict())}")

desktop = MyDesktop(display, confirm=confirm)
```

```typescript
import type { BetaComputerConfirmContext } from "@anthropic-ai/sdk/helpers/beta/toolsets";

const ASK_FIRST = new Set(["type", "key", "hold_key"]);

async function confirm(ctx: BetaComputerConfirmContext): Promise<boolean> {
  if (!ASK_FIRST.has(ctx.member)) {
    return true;
  }
  return askUser(`${ctx.member}: ${shown(ctx.input)}`);
}

const desktop = new MyDesktop(display, { confirm });
```

The two versions share a weakness. Each names the tools to ask about and waves through the rest, so a tool that you add to the driver next month runs unprompted.

A policy that *fails closed* reverses the test. It approves only `screenshot`, `zoom`, `cursor_position`, and `wait`, the four tools that leave the desktop unaffected, and asks about anything else. In Python the condition becomes:

```python
NO_EFFECT = {"screenshot", "zoom", "cursor_position", "wait"}

def confirm(context: BetaComputerConfirmContext) -> bool:
    if context.member in NO_EFFECT:
        return True
    return ask_user(f"{context.member}: {shown(context.input.to_dict())}")
```